Meeting Events is the group of Zoom WebSocket events about meetings in the Zoom plugin's WebSockets event reference, a file in Anthropic's knowledge-work-plugins repository. The group has nine members: `meeting.created`, `meeting.updated`, `meeting.deleted`, `meeting.started`, `meeting.ended`, `meeting.participant_joined`, `meeting.participant_left`, `meeting.sharing_started` and `meeting.sharing_ended`. Each name is the string that appears in the top-level `event` field of a message.